**I remember the MCP spec saying servers shouldn't close the SSE stream until the response goes out. Did a proposal change that?**

Yes, SEP-1699 changed it. That Model Context Protocol (MCP) proposal, created on 2025-10-22, rewrote the Streamable HTTP transport rule about server-sent events (SSE) streams. The sentence you remember was:

> The server SHOULD NOT close the SSE stream before sending the JSON-RPC response for the received JSON-RPC request

SEP-1699 replaced it with:

> The server MAY close the connection before sending the JSON-RPC response if it has sent an SSE event with an event ID to the client

The early close depends on an event ID having been sent first. SEP-1699 is Final and does not reflect later protocol changes, so the current specification has the authoritative wording.